An architecture studio has a small program on every Mac that searches drawing archives, and the office's IT person wants Claude to use it without each designer setting it up. A `stdio` (local command) entry in `managedMcpServers` does this in Claude Desktop on 3P.

```json
{
  "name": "drawings",
  "transport": "stdio",
  "command": "/usr/local/bin/drawings-mcp",
  "args": ["--archive", "/Volumes/Projects"],
  "env": { "LOG_LEVEL": "info" }
}
```

`command` is the absolute path to the MCP server executable on the user's machine. `args` is a string array with one argument per entry, and `env` maps names to values for the command's environment variables. `command` is required unless `platformOverrides` gives one for at least one operating system. Values that a bootstrap server delivers need user approval by default, unless machine-scoped device management set that server's address; values in an MDM profile need none.